A regional library network is adding a Claude-based catalog assistant, and its IT manager is pricing an overnight paging service in case Anthropic reports misuse at 3 a.m.

Whether that is needed under Enterprise Frontier Safeguards (beta) depends on one thing: did the organization confirm the program requirements when it accepted the terms? This one didn't. Anthropic therefore doesn't ask it for 24/7 coverage, and it has days, not hours, to respond. Anthropic also expects these reports, called Safety Cases, to be rare.

The fitting setup is a queue that someone checks every working day, with alerts routed into it. Because Anthropic doesn't notify you automatically about a new Safety Case, the alerts come from monitoring your storage or polling the Safety Cases API (beta). A company that did confirm the requirements must respond to Anthropic's alerts within 48 hours.